Whenever a caterer uploads a revised guest list, a menu-costing app tears down the Claude agent's run and starts a fresh one that includes the new file. The developer would like to hand over the extra document and leave the run in place.

Claude Managed Agents (beta) lets code attach a further file to a session that is already open. Upload the list first with `client.beta().files().upload(...)`, then call the session's resources endpoint in the Anthropic Java SDK:

```java
import com.anthropic.models.beta.sessions.BetaManagedAgentsFileResourceParams;
import com.anthropic.models.beta.sessions.resources.ResourceAddParams;

var resource = client.beta().sessions().resources().add(session.id(), ResourceAddParams.builder()
    .betaManagedAgentsFileResourceParams(BetaManagedAgentsFileResourceParams.builder()
        .fileId(file.id())
        .build())
    .build());
```

The session ID is the first argument. The file description is wrapped in `ResourceAddParams`, imported from `com.anthropic.models.beta.sessions.resources`, through its `betaManagedAgentsFileResourceParams(...)` method.